The Theme examples plugin works out which project a session in a git worktree belongs to by asking Claude Code for the session's folder and repository. It then looks from the project folder upward for an entry named `.git`, and it opens no file. It writes a line to Claude Code's debug log saying how it found the project, with no path in it. If a background step fails, the plugin adds a dim line with the error's own words to the transcript, and that line is not sent to Claude.